**Q: Zoom Server-to-Server OAuth token: where do I get its scopes?**

The example `getTokenInfo` function in the Authorization Patterns reference of the Zoom plugin for Claude reads them from the token itself by decoding it as a JWT. The function splits the access token on `.`. If that yields three parts, it base64-decodes the second part, parses it as JSON, and returns `scope`, `exp` and `aud`:

```javascript
const parts = accessToken.split('.');
if (parts.length === 3) {
  const payload = JSON.parse(Buffer.from(parts[1], 'base64').toString());
  return {
    scope: payload.scope || '',
    exp: payload.exp,
    aud: payload.aud
  };
}
```

When the payload has no `scope`, an empty string is returned for it. This decoding is shown for Server-to-Server OAuth; User OAuth scopes must be stored during token exchange.